Amazon Bedrock's `bedrock-runtime` endpoint is one of the places where Claude Haiku 4.5 can be called. This endpoint provides two APIs, InvokeModel and Converse, and it serves Claude Haiku 4.5 in addition to the main Amazon Bedrock offering, which also carries the model. Anthropic lists the two as separate platforms for Claude Haiku 4.5, so a developer working on Bedrock has two routes to the same legacy Haiku model.